**Q: I've estimated jobs for years, and my worry is margin leaking to a customer. With Claude for Manufacturing, do internal numbers stay out of the quote file?**

They are meant to. Under the plugin's shared reply rules, the customer's file holds only what the sendable block of the reply holds. Internal figures, meaning hours, rates, margin and the cost build-up, go in their own file, the internal cost sheet, and never into the customer's. Files are named for what they are plus their reference, as in these examples:

```
quote-Q-EXAMPLE-MEDICAL-4402A-01.docx
cost-sheet-Q-EXAMPLE-MEDICAL-4402A-01.xlsx
NCR-2026-0141.docx
```

The skill names each file in the reply.